**Service principal exists, key exists. What's left on the Azure CLI side for Claude CMEK?**

One role assignment. For a customer-managed encryption key (CMEK) in Azure Key Vault, give Anthropic's service principal the "Key Vault Crypto Service Encryption User" role, scoped to the key itself and not the vault. Look up the vault's resource ID first, then append the key path:

```bash
VAULT_ID=$(az keyvault show --name <your-vault-name> --query id -o tsv)

az role assignment create \
  --role "Key Vault Crypto Service Encryption User" \
  --assignee-object-id <sp-object-id> \
  --assignee-principal-type ServicePrincipal \
  --scope "${VAULT_ID}/keys/<your-key-name>"
```

The `/keys/<your-key-name>` suffix is what narrows the grant to that single key. Here `<sp-object-id>` is the `id` of the service principal you created. With this role, Anthropic's application can read the key's metadata and use the key to wrap and unwrap other keys.